# Troubleshooting: a tunnel rejects MCP traffic after a certificate was archived

**Applies to:** the Tunnels API of the Claude API, which is in research preview.

**Symptom.** Someone archived a certificate on a tunnel, the request succeeded, and the tunnel now rejects MCP (Model Context Protocol) traffic.

**The call involved.** Archiving is done with `POST /v1/tunnels/{tunnel_id}/certificates/{certificate_id}/archive`, sent with the required header `anthropic-beta: mcp-tunnels-2026-06-22`. It answers with a `BetaTunnelCertificate` object, the Tunnels API's representation of a CA (certificate authority) certificate attached to a tunnel.

**What to check.** Find out whether the archived certificate was the only non-archived one left on that tunnel. Archiving takes a certificate out of the set Anthropic trusts for the tunnel. The Tunnels API allows this even for the last remaining certificate, so a successful response does not tell you that another trusted certificate is still in place. Once none is left, rejecting MCP traffic is the tunnel's defined behavior.

**A misleading sign.** The archived certificate's record still exists, because the endpoint retains it. The existence of that record does not mean the certificate is trusted: the record stays while the trust is removed.

**Fix.** Add a new certificate to the tunnel. The rejection lasts until a new certificate has been added.

**Prevention.** When replacing a tunnel's only certificate, add the replacement first and archive the old one afterward, so the tunnel always has a non-archived certificate.